A trade, in the vocabulary of a measured latency search on a Claude API workload, is a kept change that costs quality or money. It did its job when measured alone, but at a price. Trades are handled separately when combinations, meaning sets of changes switched on together, are built. The combination that turns on all kept changes excludes them, and further combinations consist of that set plus each trade in turn, one at a time.